After installing an unrelated extension, Tomás has to reload his VS Code window. He spent the morning asking Claude Code quick asides about a payment module, and he has been copying the answers into a scratch file in case the reload wipes them.

The scratch file isn't needed for the reload. In the Claude Code VS Code extension (v2.1.227 or later), questions asked with `/btw` form a thread in the side question panel, and that thread survives window reloads.

The thread isn't permanent storage, though. Claude Code keeps only the newest 20 exchanges. It also expires stored threads on the schedule of the `cleanupPeriodDays` setting, as long as it can safely determine the retention period. When Tomás moves on to another part of the code and wants an empty thread, he clicks the trash icon in the side question panel.